A Python service that summarizes sales calls sits behind a shared proxy that identifies callers by `X-Api-Key`. Another team owns the proxy and cannot change it this quarter. The Anthropic Python SDK 2.0.0, which uses Claude API version `2026-10-21`, sends the key as `Authorization: Bearer <key>`, so the proxy turns requests away.

An `auth` function on the HTTP client moves the key back. It runs on every request the client sends, including retries:

```python
import httpx2
from anthropic import Anthropic, DefaultHttpxClient


def send_x_api_key(request: httpx2.Request) -> httpx2.Request:
    if request.headers.get("Authorization") == f"Bearer {api_key}":
        del request.headers["Authorization"]
        request.headers["X-Api-Key"] = api_key
    return request


client = Anthropic(api_key=api_key, http_client=DefaultHttpxClient(auth=send_x_api_key))
```

The function swaps headers only when `Authorization` holds this key, and it returns the request in every case. For `AsyncAnthropic`, pass the same function as `http_client=DefaultAsyncHttpxClient(auth=send_x_api_key)`.